**Message shape for an image plus an instruction**

*I've got my PNG as a base64 string already. Where does it go in the request, and where do I tell Claude what to do with it? Python SDK.*

Both go in one user message. With the Anthropic Python SDK, `content` is a list of blocks: an image block carrying the encoded file, and a text block carrying your instruction. The Claude Cookbook transcription examples place the image first.

```python
message_list = [
    {
        "role": "user",
        "content": [
            {
                "type": "image",
                "source": {
                    "type": "base64",
                    "media_type": "image/png",
                    "data": base64_string,
                },
            },
            {
                "type": "text",
                "text": "Transcribe this text. Only output the text and nothing else.",
            },
        ],
    }
]
```

Here `base64_string` is your encoded image. Pass `message_list` as the `messages` argument of `client.messages.create`, where `client` is an `Anthropic()` instance.